Enterprise Frontier Safeguards (EFS) access on Claude Platform, in beta, means that workspaces configured to retain data may keep copies of your API requests and responses, either in Anthropic-managed storage or in your own bucket. Your team can read a copy in only two cases: you connect **Safety Case and Transcript storage**, or Anthropic flags the copy for your review. Later changes to workspace or organization settings don't remove copies that were already kept.